After asking Claude to "Research the top project management tools for small teams and write up a comparison," a user can shut the laptop and check back later to find the comparison in the same conversation. The work continues because more involved tasks run in the cloud in the new Claude experience, the merger of chat and Claude Cowork (Pro, Max, and Ultra, plus Team and Enterprise with Chat and Cowork unified on). A job that touches local files or apps is different, since Claude Desktop has to stay open for it.